`BaseUrl` tells an `AnthropicClient` in the Anthropic C# SDK where to send Claude API requests. Left alone, it is `"https://api.anthropic.com"`. A different address can be given through the property itself or through the `ANTHROPIC_BASE_URL` environment variable:

```csharp
using Anthropic;

AnthropicClient client = new() { BaseUrl = "https://example.com" };
```

The credential options work differently: neither `ApiKey` nor `AuthToken` comes with a default value.